**Q: I'm new to managing keys for our organization. I'd like to switch off one of our Claude API keys for a while and bring it back later. Is that possible?**

Yes. The Claude API's beta reference has a pair of endpoints for this. Disable API Key turns a key off until it is enabled again, and Enable API Key turns a disabled key back on.

```
POST /v1/organizations/api_keys/{api_key_id}/disable
POST /v1/organizations/api_keys/{api_key_id}/enable
```

Call the first with your key's ID when you want it paused, and call the second with the same ID when you want it working again. Avoid the similar-looking `/revoke` endpoint for a temporary pause, since revoking turns the key off permanently.